Once turned on, risk detection gives a self-hosted Claude Managed Agents server a daily review of its agents' sessions. Claude Haiku 5.5 performs the reviews, and the feature tells you when an agent does something risky. It can also alert you to high-risk behavior by email and pause risky agents automatically, if automatic pause is turned on. Some servers can't run risk detection, so check its availability details first.